An RBAC (role-based access control) Group originates in one of two ways: the identity provider provisions it, or it is created directly, such as in the organization's admin settings. The Anthropic Terraform provider labels the first kind `"scim"` and the second kind `"direct"`, and these are the only available values. They appear in `source_type`, a string attribute on each item of the `anthropic_rbac_groups` data source.